**Splitting a one-string system prompt from the command line**

The Claude Code CLI takes a system prompt as a single string through `--system-prompt` or `--system-prompt-file`, so no array exists to hold a boundary between static and per-request text. Starting with Claude Code v2.1.275, a dedicated line does that job. At the first line consisting solely of `__SYSTEM_PROMPT_DYNAMIC_BOUNDARY__`, Claude Code cuts the prompt into two blocks and deletes the line. TypeScript Claude Agent SDK code should instead use an array with the imported constant, which needs no marker line:

```typescript
systemPrompt: [instructions, SYSTEM_PROMPT_DYNAMIC_BOUNDARY, ticketContext]
```